An analytics manager's team wants a new dashboard but cannot agree on what it should show. He asks whether there is any point involving an AI system before the requirements exist.

Anthropic describes a similar case from inside the company. One of its data scientists came to Claude Cowork with an idea for a new analytics dashboard while the team was still figuring out what it should show. Because Claude Fable 5 could read the team's usage data during the conversation, it knew which problems take weeks to get noticed, and it ranked the metrics that would have caught them sooner. By the end of the conversation, according to Anthropic, the data scientist had a shortlist of metrics worth adding and a clickable prototype. Access to real data made that ranking possible, so the manager should share his files or connect his tools.